For a recruiting tool in which Claude submits résumés to job boards, a developer is building an approval dialog. He has been tracking the current page in his own variable, and he doesn't know how to learn what Claude is about to do.

The beta browser toolset in Anthropic's Python and TypeScript SDKs hands that information to the `confirm` callable, the function that approves or refuses calls, as a `BetaConfirmContext`. Import it from `anthropic.tools.browser` in Python or `@anthropic-ai/sdk/helpers/beta/toolsets` in TypeScript. It exposes `member` (the action's name), `input` (with `.to_dict()` in Python), and `tab_url` (TypeScript: `tabURL`), which can be `None` (TypeScript: `undefined`).

```python
import json
from anthropic.tools.browser import BetaConfirmContext

def confirm(context: BetaConfirmContext) -> bool:
    page = context.tab_url
    where = json.dumps(page, ensure_ascii=True) if page else "a tab with no URL"
    detail = json.dumps(context.input.to_dict(), ensure_ascii=True, indent=2)
    return ask_user(f"Allow {context.member} on {where}?\n{detail}")
```

`ask_user` is his dialog function.